# Refactoring: replace a `running` flag with a set of workflow run IDs (Python)

A first attempt at following dynamic workflow runs in Claude Managed Agents (beta) might keep one boolean, set on `workflow_run.created` and cleared on `workflow_run.status_ended`. A workflow run is what the agent starts for work with many pieces, and a flag cannot say which run an event belongs to. If two runs are open and one ends, the flag reports that none is.

The replacement keys on `workflow_run_id`, which both events carry:

```python
open_runs: set[str] = set()
with client.beta.sessions.events.stream(session.id) as stream:
    client.beta.sessions.events.send(
        session.id,
        events=[{"type": "user.message", "content": [{"type": "text", "text": task}]}],
    )
    for event in stream:
        match event.type:
            case "workflow_run.created":
                open_runs.add(event.workflow_run_id)
            case "workflow_run.status_ended":
                open_runs.discard(event.workflow_run_id)
                print(f"Run {event.workflow_run_id} ended: {event.result.type}")
            case "session.status_idle":
                if not open_runs and event.stop_reason.type == "end_turn":
                    break
            case "session.status_terminated":
                break
```

Custom tool handling is omitted here for brevity.

**What changed.** Each run stays in the set from its creation until its own ending event. A follow-up run, started by the agent in the turn it takes after an earlier run ends, enters under a new ID. On `status_ended` the loop removes one ID, prints it beside `event.result.type`, and returns to the stream without breaking. TypeScript does the same with `openRuns.delete(event.workflow_run_id)`.

**What must not touch the set.** `workflow_run.error` has no `case`. The `match` passes over unlisted types, and an error event is not a run's end.

**What ignores the set.** `session.status_terminated` breaks immediately, whatever `open_runs` contains and without looking at a stop reason.

The outer structure is unchanged by the refactor: a `with` block on the stream, the task's `send` inside it, then `for` and `match`.